Researchers who already keep a library of papers often want new search results sorted next to it, with previously read papers recognized, and without uploading each file by hand. If the collection is stored in Google Drive, connecting Claude's Google Drive integration provides this. Claude gains the ability to search the stored papers, spot the ones already read, and place new literature review findings beside the existing library.